# Decision guide: an array or `"dynamic"` for a skill's `resources`

Server authors who use the MCP Skills Extension (SEP-2640, Final status, created 2026-04-23) to serve Agent Skills must fill in `resources` on every skill entry. Only two forms are valid. Leaving the field out, or supplying any third kind of value, makes the entry invalid, and hosts MUST NOT load it.

**Use the array when stable digests can be published.** It holds one `{uri, digest, size}` triple for `SKILL.md` and one for each supporting file, where the digest is a SHA-256 hash of the file. Hosts verify content against this array, and a user's approval binds to it. Two obligations come with the choice:

- Each `size` MUST be the byte length of the raw content that the digest covers. Hosts use it to enforce limits and to decide whether a file is worth fetching before they retrieve anything. A read of a different length fails verification just as a digest mismatch does, even when the host never hashes it.
- Files of skills nested inside this one count as supporting files and belong in the array. They may also appear in the nested skill's own entry, and editing a nested skill changes the enclosing skill's set.

**Use `"dynamic"` when content is generated so that stable digests are impossible.** In that case the server MUST send this in place of the array:

```json
{ "resources": "dynamic" }
```

The explicit marker lets a host distinguish a skill that is unverifiable on purpose from a malformed entry. It has a cost: the skill offers no content integrity and cannot be content-bound, meaning tied to a verified set of files. Hosts MAY refuse to load it, and authors SHOULD expect that some will.